An intern at a map-printing shop writes a checker script for the database logins of the shop's self-hosted Claude Managed Agents deployment, so that a bad login is caught before an upgrade. What should it test?

The server starts after an upgrade, from any release, only if each connection string meets these credential rules:

- The username contains no `:`.
- The password appears only after the username in a URL, in the `password` key, or in `PGPASSWORD`.
- `password=` never appears inside another value.
- In a `key=value` string, when another key follows `password` or `sslpassword`, the password is in single quotes, and any quote or backslash in it is escaped with a backslash.

For example, the password `map's\ink` followed by another key has to be written like this:

```
password='map\'s\\ink'
```

The script should run against every connection string in the database settings.